Bjorn maintains an SDK repository and wants the next release to carry a particular number. His first idea is to change the number directly in the package's files.

The `CLAUDE.md` of anthropic-sdk-rust rules that out: release automation writes the version, so it isn't edited by hand. Where PRs add changelog entries, a maintainer sets the next release's version by adding the file `.changelog/version`. It holds one line, a version higher than the current one, such as:

```
2.0.0
```

A PR that adds only that file needs no changelog entry of its own.

The arrangement differs if `.version-manifest.json` doesn't exist. Release automation then writes `CHANGELOG.md` and the version files from the commit subjects, and a manual edit is overwritten or conflicts with the release PR. Bjorn checks whether the manifest exists before he does anything.